**Our service already sends `code_execution_20250825` on Claude API requests. The Agent Skills examples I've seen use `code_execution_20260521`. Do we have to migrate before adopting Skills?**

You don't. Agent Skills need the code execution tool enabled, and any current version of that tool meets the requirement. `code_execution_20260521` works, and so do other versions such as `code_execution_20250825`. The version is chosen through the tool's `type` in the `tools` list of your Messages API request. In Python, the newer of those two is enabled like this:

```python
tools=[{"type": "code_execution_20260521", "name": "code_execution"}]
```

To run Skills on a different version, set `type` to that version's tool type, as your service already does with `code_execution_20250825`. The Skills themselves are listed separately, in the request's `container.skills`.